Overnight, an astronomy club's question-and-answer app logged several failed second attempts. Each one followed a refusal from `claude-fable-5-1`, went to another Claude model, and came back with status 529 instead of the 400 that the developer expected.

The app uses fallback credit (beta, header `fallback-credit-2026-07-01`): a refusal can carry a token, and the retry sends it so that caching isn't paid for twice. The message was:

```text
fallback_credit_token: redemption temporarily unavailable
```

This is a 529 `overloaded_error`, while the other token errors are 400 `invalid_request_error` responses. It says that the token can't be checked at the moment. The developer should send the same request again with the same token, inside the 5-minute window. After 5 minutes the token has expired and the retry has to go without it. An app that calls Claude through the SDK gets retries of this status automatically.